Hana, an IT administrator at a university, retired the project label "Spring Pilot" last year. The program is back, so her script sent the same text again. The call succeeded, yet the label is still retired.

This is how the Add Project Tag Value endpoint of the Claude Admin API behaves. The endpoint, in beta for eligible Claude Enterprise organizations, adds a value to a project tag key's list. When the text is already on the list, compared exactly and case-sensitively, the existing value is returned unchanged. An archived value stays archived; sending it again does not revive it.

A successful status therefore doesn't show that the value is active. Hana's script should read `archived_at` in the response: `null` means active, and a datetime means archived. A response containing this field tells her the value remains archived:

```json
"archived_at": "2019-12-27T18:11:19.117Z"
```